**Our Zoom Phone Smart Embed widget shows up fine, but nobody can place a call. Is that a known kind of problem?**

It is. The Zoom plugin for Claude has a phone reference built from common recent Developer Forum questions, and it lists a widget that loads while outbound or inbound calling does not work as one of three frequent Smart Embed complaints. The second is a Smart Embed login screen that appears but never completes. The third is inconsistent behavior from `zp-make-call` or from search-and-match. The reference groups all three under one heading, Smart Embed sign-in or calling failures, and gives them a shared answer pattern that begins with checking the approved domain.